**When the first slide image has a different name**

A conference organizer looks for `slide-1.jpg` after Claude renders her 40-slide program deck and finds no file by that name. The pptx skill in Anthropic's anthropics/skills repository explains why: `pdftoppm`, the tool that turns the deck's PDF into JPEG images, zero-pads its output filenames according to page count.

| Pages in the deck | First image |
|---|---|
| Under 10 | `slide-1.jpg` |
| 10-99 | `slide-01.jpg` |
| 100 or more | `slide-001.jpg` |

Her 40-page deck falls in the middle range, so the first image is `slide-01.jpg`. The names begin with `slide` because the skill runs `pdftoppm -jpeg -r 150 output.pdf slide`. Its next command, `ls -1 "$PWD"/slide-*.jpg`, matches all three naming patterns and prints the actual paths, which Claude passes directly to the view tool.